The University of Washington's MacCoss Lab, home of the Skyline protein analysis software and part of Anthropic's Claude for Open Source program, has an earlier tie to Anthropic through one of its former members. A footnote in Anthropic's article about Brendan MacLean's use of Claude Code at the lab identifies that past member as Anthropic co-founder Dario Amodei.